Kenji works frontline support for a booking service. A customer says a workflow does not behave the way they expected, and he cannot tell whether to send it to a senior colleague, a developer, or a product manager.

The customer-escalation skill in Anthropic's customer-support plugin makes this choice its fourth step. It routes an escalation to one of five targets: L2 Support, Engineering, Product, Security, or Leadership. L2 means senior support or technical support specialists, who take issues from frontline (L1) agents when deeper investigation or advanced troubleshooting is required. According to the skill's escalation tiers, senior support passes confirmed bugs and infrastructure issues to Engineering, and passes feature gaps or workflows that don't match customer expectations to Product. Kenji types `/customer-escalation` with the issue, and Claude uses those tiers to identify the target.